Building a multi-modal application with the LlamaIndex data framework is one of six topics covered under "LlamaIndex <> Claude Cookbooks", alongside basic RAG, query routing, sub-questions, the ReAct agent and multi-document agents. A developer looking for help with multi-modal work opens the `third_party/LlamaIndex` folder of `anthropics/claude-cookbooks` and uses the notebook named `Multi_Modal.ipynb`.